**Sonnet 4.6 to Sonnet 5: should I expect better accuracy from a prompt audit?**

*I heard audits raised accuracy on Opus.*

The measured gain on that migration was cost, not accuracy. In Anthropic's support-desk evaluation, moving from Claude Sonnet 4.6 to Claude Sonnet 5 and auditing the prompts lowered the cost per ticket while accuracy stayed the same. The accuracy improvement you heard about came from the other migration in that evaluation, Claude Opus 4.8 to Claude Opus 5, where audited prompts were both cheaper and more accurate. To try it on your own project, run `/claude-api prompt-audit` in Claude Code; it reads your prompts and request code and reports what was written for a different model.